**Exercise: who can reach GitHub?**

Read this Python SDK code for Claude Managed Agents (beta), then answer the questions. The `multiagent_20261001` type that it uses is unavailable on Amazon Bedrock.

```python
research_agent = client.beta.agents.create(
    name="researcher",
    model="claude-haiku-5-5",
    mcp_servers=[
        {"type": "url", "name": "github", "url": "https://api.githubcopilot.com/mcp/"},
    ],
    tools=[{"type": "mcp_toolset", "mcp_server_name": "github"}],
)

lead_agent = client.beta.agents.create(
    name="lead",
    model="claude-opus-5-6",
    tools=[{"type": "agent_toolset_20260401"}],
    multiagent={
        "type": "multiagent_20261001",
        "subagents": {
            "type": "enabled",
            "predefined_agents": [{"type": "agent", "id": research_agent.id}],
        },
    },
)

session = client.beta.sessions.create(
    agent=lead_agent.id,
    environment_id=environment.id,
    vault_ids=[vault.id],
)
```

**1. Which lines give the researcher its server?** The `mcp_servers` entry declares the server under the name `github`, and the `mcp_toolset` entry refers to it by that name. Both sit in the researcher's own definition, because MCP servers are scoped to the agent.

**2. The vault is passed to the session that runs the lead. Can the lead call GitHub?** It cannot, because its definition declares no GitHub server. The vault's role here is to supply the GitHub credential to the researcher's thread.

**3. The lead defines an inline agent, an unsaved agent created while delegating. Which MCP servers does it get?** It gets those of the lead, the agent that the session runs, along with the lead's tools. It has no definition of its own.

**4. The lead later gains MCP servers that its delegates should not use. What changes?** Saved agents are limited by declaring only the servers that each one needs. That method does not work for inline agents. To permit only listed agents, set `inline_agents` to `{"type": "disabled"}` under both `subagents` and `workflows`, and put at least one agent in each `predefined_agents` list.